**Seeing the JavaScript behind Code Mode's tool calls**

A good first trial of Claude Code's experimental Code Mode is a job that needs many tool calls, run in a project that is familiar to you. One example prompt is "Read every Markdown file in this project and list the links that point to local files that don't exist." The conversation shows the tool calls but not the JavaScript that Claude wrote to make them. To inspect that code, open the transcript viewer with `Ctrl+O` and expand one of the **Code** rows. The same shortcut, pressed a second time, returns you to the conversation.